For schema and property work, meaning how HubSpot data is structured rather than the records themselves, Claude has six tools available. Three begin with `manage_custom`: `manage_custom_properties`, `manage_custom_pipelines` and `manage_custom_object_types`. The remaining three are `discover_hubspot_schema`, `get_properties` and `search_properties`. The whole set belongs to the HubSpot integration for Claude in the Claude marketplace.